`examples/run1-webshop` is a directory in Anthropic's oncall-kit GitHub repository. It holds a complete, fictional setup run of the On-Call Kit, a reference implementation that puts Claude in a team's incident channel, for a `#checkout-oncall` channel at a made-up web shop. The files in the directory are the artifacts that the setup phases produced. The run covers a payments/checkout on-call and deliberately not CI, so that readers can see the kit discovering a team's own failure classes instead of assuming the ones CI has.